Career goals, career feedback and employee documents each have one tool named for them in Remote's Claude marketplace listing. Goals correspond to `list_employee_career_goals`, feedback to `list_career_feedback`, and documents to `list_employee_documents`. The connector that includes these three tools is Remote MCP, described in the listing as a live, secure connection from any AI tool to the employment infrastructure that Remote operates.